**Questions and answers on the eval-audit-and-sweep grid and its results**

The eval-audit-and-sweep Claude Code skill, from Anthropic's "Picking the Right Model" workshop, sweeps an eval across cells, each a model with specific thinking and effort settings.

*How many cells did the early-2026 grid contain?*
Fourteen per trial: 2 for `claude-haiku-4-5`, 6 for `claude-sonnet-4-6` and 6 for `claude-opus-4-7`, the latest model in each family then. Thinking was off or adaptive, effort was `low`, `medium` or `high`, and 3 trials of the same task set were averaged.

*Why did Haiku 4.5 get only two cells?*
The skill's sweep guide states that it had no effort parameter, which left only thinking off and on. It also did not accept adaptive thinking, so its "on" cell sent `{"type": "enabled", "budget_tokens": 4096}`. Sonnet 4.6 and Opus 4.7 received effort as top-level `output_config: {"effort": ...}`.

*Was `max` effort included?*
Not unless the user asked. It was model-specific, available on Opus 4.6 only at the time.

*Which numbers decide the result?*
Usually `cost_per_success` (total cost / passes) and `seconds_per_success` (total agent generation seconds / passes), in the guide's view, since they fold quality and efficiency into one figure. Both are infinite at zero passes. Each cell also reports `pass_rate` (passes / n_examples), `p50_latency` (median generation seconds per task) and `cost_per_task`, the mean of `(input_tokens * price_in + output_tokens * price_out) / 1e6` at current $/MTok prices.

*Does adding a model mean rerunning everything?*
No, provided the runner and plotter are separate scripts, as the guide recommends. The runner takes a trial identifier, writes one `sweep_results_<trial>.json` per trial and skips completed cells, so only the missing cells run. The plotter globs those files, averages across trials and draws, which makes plot iterations free.